At a logistics firm, several engineers submit bulk jobs that classify delivery complaints with Claude. They paste each job ID into a shared spreadsheet by hand, and entries go missing whenever someone forgets.

Claude Platform can supply those IDs itself. The jobs are Message Batches (asynchronous groups of Messages API requests), and the Claude Java SDK lists them with `client.messages().batches().list()`. Calling `.autoPager()` on the result gives something to iterate over, one batch at a time:

```java
client.messages().batches().list().autoPager().forEach(b -> System.out.println(b.id()));
```

This line prints the ID of each batch. An ID obtained this way is the value that other batch calls take, such as `client.messages().batches().retrieve(...)` to check progress, `resultsStreaming(...)` to read output and `cancel(...)` to stop a batch. Results stay available for 29 days after a batch is created.